Candidates with strong fundamentals, not rare combinations of expertise, become the hiring target when agents fill in specialized knowledge. A team staffed this way could take on varied projects without a specialist for each technology stack it uses. This is an argument Anthropic makes about agentic coding, the use of AI agents that carry out entire development tasks, in its article "What are the key benefits of transitioning to agentic coding for software development?"